**The `ARGUMENTS: <value>` fallback in Claude Code skills**

`ARGUMENTS: <value>` is the form in which Claude Code adds a user's arguments to a skill whose content lacks the `$ARGUMENTS` placeholder. Normally `$ARGUMENTS` marks where the passed arguments go, as one string. If the placeholder isn't in the skill, the arguments are appended in this labeled form instead. The behavior is described in the skills reference of the claude-code-setup plugin, part of the anthropics/claude-plugins-official repository.